**Q: Agent Skills frontmatter: which fields are mandatory?**

Two of them: `name` and `description`. Every `SKILL.md` file (the required file in an Agent Skills directory) must set both in its YAML frontmatter. The other four fields that the Agent Skills specification defines are optional:

- `license` gives a license name or refers to a bundled license file.
- `compatibility` states environment requirements, such as the intended product, system packages or network access.
- `metadata` is an arbitrary map from string keys to string values.
- `allowed-tools` is a space-separated string of pre-approved tools that the skill may use. It is experimental, and support may vary between agent implementations.

A skill that leaves out all four optional fields is still valid, provided that `name` and `description` are present and meet their constraints.